**Briefing: commentators and aggregators in reg-feed-watcher**

Regulatory news often arrives first through someone other than the regulator. The `reg-feed-watcher` skill in the regulatory-legal plugin of anthropics/claude-for-legal allows such feeds but handles them more cautiously than primary ones.

*Where they are listed.* The skill's directory holds `references/source-catalog.md`, a curated catalog of RSS, JSON and HTML sources. Secondary/aggregator is one of its categories, next to US federal, US state, EU/UK and international. The skill uses the catalog when new sources are being configured or when the user's watchlist has coverage gaps.

*Who counts.* The skill names IAPP, FPF, Hogan Lovells, Covington, Lexology, JD Supra, Artificial Lawyer and LawSites, along with similar commentators and aggregators. They report on primary regulatory action but are not the primary source.

*How they are marked.* An item from one of these feeds keeps its feed-name tag and gains a second one:

```
[IAPP Daily Dashboard] [secondary source]
```

When the item describes something a regulator did, the skill tells Claude to add a "Trace to primary" note in the digest. The note links to the regulator's site if the link is known, and otherwise says to find the item on `<regulator>.gov` before relying on it.

*How they are ranked.* Every item in a digest receives a materiality tier reflecting how much it matters under the user's threshold. A secondary report cannot earn the "Always material" tier on its own strength. Claude is told to bump it down a tier, and it stays there until the primary source is located.